**Say I've got a bunch of screenshots in a Claude Code conversation and the API rejects a couple for being too big. Do I lose all of them? Do the bad ones come back on my next message?**

Neither, provided the API lists the images it refused. Claude Code 2.1.333 improved recovery for the case where the API refuses images for their size and names which ones. Only the listed images are removed, so the rest of your screenshots stay in the conversation. The removal also lasts: those images stay removed on later turns. The improvement is tied to both conditions, a refusal because of size and a list of the offending images.